**The `deny file-write*` rule for Claude Desktop's temporary files**

This rule goes in the `sandbox-exec` profile of a corporate launcher, the organization's program that starts Claude Code for Claude Desktop on 3P on macOS:

```text
(deny file-write* (regex #"^/private/var/folders/[^/]+/[^/]+/T/(\.?com\.anthropic\.|android-setup\.|ccd-|claude-|dxt-|hlsp-|mcpb-|xcrun_db)"))
```

It stops the commands that Claude runs from changing files in the user's temporary folder that Claude Desktop and macOS's developer tools use from outside the launcher's sandbox. Position matters: place it after the rules that allow writes.